**I've been running `ant auth logout --all` after every admin session as a habit. Overkill?**

It is whenever you have another profile. In the Anthropic CLI, `ant auth logout --all` removes every profile and every credential, including the unprivileged ones you use daily.

The goal after a privileged login is to stop the privileged profile from staying active, since a login that names a profile activates it. When `ant profile list` shows another profile, switch to that with `ant profile activate <profile>`. The full logout is for the one case where there is no other profile to activate, and it's written like this:

```sh
env -u ANTHROPIC_BASE_URL ant auth logout --all
```